# Transaction and Batch Bundles Compared

The fhir-developer skill belongs to Anthropic's Claude for Healthcare plugin, published in the GitHub repository anthropics/healthcare. Its subject is FHIR API development, covering R4 resources, SMART authorization and endpoint patterns. One of its reference files, `references/bundles.md`, deals with FHIR Bundle operations and sets two kinds of bundle side by side: the transaction and the batch. The plugin's README marks everything in the plugin as experimental, provided as-is for evaluation against test or sandbox systems, and not validated for clinical use.

Both kinds of request are resources with `"resourceType": "Bundle"` that hold a list of entries. The `"type"` field tells them apart, and it determines what happens when one entry goes wrong.

| | Transaction | Batch |
|---|---|---|
| Request `type` | `transaction` | `batch` |
| Response Bundle `type` | `transaction-response` (on success) | `batch-response` |
| Atomicity | All-or-nothing | Each entry stands alone |
| When an entry fails | The entire bundle fails | Other entries can still succeed |
| Suited to | Related data that must succeed together | Independent operations |
| Outcome | One success or failure | A status per entry |

A transaction is atomic, which means that the entries are treated as a single unit. Either every entry succeeds or none does, and the client learns one overall result. This suits data whose parts depend on each other.

A batch makes no such guarantee. Its entries are processed independently, partial success is allowed, and the reply reports on each entry separately. It fits operations that have no bearing on one another.

The response types mirror the request types, with one condition. A batch is answered with a `batch-response` Bundle, while a `transaction-response` Bundle is the answer to a transaction that succeeded.